**Q: Which Dx Reporting skill is for writing DevExpress reports entirely in code?**

That is `devexpress-reports-core`. This skill in the Dx Reporting plugin for Claude is for building, changing and fixing DevExpress reports in code through the XtraReports runtime API, and it applies to both .NET and .NET Framework. Its marketplace description lists the pieces it works with: `XtraReport` classes, bands, the `XRLabel` and `XRTable` controls, expressions, group totals and page numbers. A request such as adding a group total or page numbering to a report defined in code would fall under it, while hosting a viewer in a specific UI framework belongs to the plugin's platform skills.